Nadia builds internal tools and is happy with Sonnet for most edits in Claude Code. Before big decisions she pastes the plan into a separate chat with another model, which is getting tedious.

The advisor tool does that handoff inside the session: Claude consults a second model, which receives the full conversation. With a Sonnet main model, three pairings are common:

- **Opus advisor:** Sonnet handles routine work and escalates planning, ambiguous failures and completion checks to Opus.
- **Fable advisor:** Fable guidance at decision points without running Fable throughout. It requires Fable access.
- **Sonnet advisor:** a lower-cost second opinion for catching routine oversights.

She sets one with, for example, `/advisor opus`. The advisor must rank at or above the main model, so Sonnet 5.5 needs Opus 5 or later. The tool is deprecated and turns off in January 2027; Anthropic recommends a single strong model through `/model`.